**A crossword helper that pastes notes into the next message**

Solvers using a crossword helper app want to watch Claude work through a clue as it happens and then ask follow-up questions. The app's developer has a workaround for continuity: copy whatever reasoning text appeared on screen and paste it into the solver's next message.

The Claude API offers a structured route through its thinking feature. Claude's thinking arrives in thinking blocks, and these blocks have summaries and signatures. They can be streamed, which suits the live view that solvers asked for. They can also be sent back to the Claude API, and Anthropic documents rules for doing so. The developer should replace the paste-in trick by handling thinking blocks as blocks and returning them according to those rules. The Thinking blocks reference covers summaries, signatures, streaming, and the return trip, along with the related redacted thinking blocks.